**I saved the `btgt_` ID from a Claude Tag attachment. Is that enough to look it up later in Python?**

No, you need the Bundle's ID as well. A Bundle target (one Bundle attached to one Slack channel or workspace) does not contain the ID of its Bundle, and requests for the target require both values. Store the pair together. With the Python SDK, the target ID is the first argument and the Bundle ID goes in `bundle_id`:

```python
client = anthropic.Anthropic()

target = client.beta.organization.claude_tag.bundles.targets.retrieve(
    "btgt_011CZkZpBv9yQd6wKhAr8MnU1CZkZwPd5fSj8tMxUr3ZcH",
    bundle_id="capp_011CZkZjLP1cWxj5EtMmdgbq",
)

print(target.type)
```

The Claude Tag API is in beta and is limited to Claude Enterprise organizations.